Four questions shape a subagent definition in the Claude Agent SDK, and each has its own field. When should Claude delegate to this separate agent instance? That answer goes in `description`. How should it behave, and with what expertise? That is `prompt`. What may it do? The limit is `tools`. Which model should replace the default for it? A value such as `"sonnet"` goes in `model`. A TypeScript entry in the `agents` option shows them together:

```typescript
"code-reviewer": {
  description: "Expert code review specialist.",
  prompt: "Check for performance issues and security vulnerabilities.",
  tools: ["Read", "Grep", "Glob"],
  model: "sonnet"
}
```